A field engineer is halfway to the airport when she wonders what happens if her departure slips by hours or disappears from the board. She does not want to sort out alternatives and claims alone at the gate.

For trips booked through the LetsFG plugin for Claude, LetsFG says its work continues after the purchase. It does three things: it tracks delays and cancellations, it sends rebooking options, and it checks the traveller's compensation. These commitments appear on LetsFG's listing in the Claude marketplace as part of its booking service. For the engineer, a disrupted flight would bring alternative options from LetsFG and a check on whether she is owed compensation.